Reviewing a teammate's pull request, a platform engineer finds that two capitalised words in the sandbox policy were replaced with wildcards. The teammate assumed they were unfinished template text.

The file is `policy.yaml` in the NVIDIA OpenShell quickstart for Claude Managed Agents (`anthropics/claude-quickstarts`), and the words are `SESSION_ID` and `ENVIRONMENT_ID`. They are placeholders that should be left in. `on-work.sh`, the script that creates an OpenShell sandbox for a claimed session, fills them in per session, so the allowed routes on `api.anthropic.com` point at that session and its own environment.

A wildcard would weaken that scoping. OpenShell matches a request's method and path, not its credentials. With a wildcard in place, the same routes would be open on any other session the sandbox held a credential for. The engineer asks for both placeholders to be restored.